Prompt caching, which reuses prompt content marked with `cache_control` across requests, is supported in the Message Batches API. Cache hits in a batch are provided on a best-effort basis and are not guaranteed. The reason lies in how batches run: their asynchronous requests can be processed concurrently and in any order.